**Plugin components in Claude Code**

Components are the working parts of a Claude Code plugin, such as skills, agents, hooks, and MCP servers. A plugin may contain them in any combination, and no specific kind is required. A plugin whose only component is a single skill, such as a greeting, is valid, and it is the smallest example that still shows how a plugin is laid out.